**`tunnel_token_minted` (Claude Compliance API activity)**

`tunnel_token_minted` is listed by `GET /v1/compliance/activities` when an access token for MCP tunnels was created. The `TunnelTokenMinted` object identifies the token with `token_id` and may include an optional `token_name`. Its optional `tunnel_id` field shows the token's reach: it holds the id of the one tunnel that the token is limited to, and it is absent for a token that is not limited to one tunnel.